A flower-delivery network recreated its Kubernetes credentials by hand, and someone stored a token under the key `token`. On the next rollout of the pods that connect Claude to the florist directory, the new pod sits in `CreateContainerConfigError`.

On a Helm install of a Claude Enterprise MCP tunnel, that status points to a Secret. The Helm value `tunnel.connectTokenSecret` must name a Secret that has a `connect-token` key, so both the name and the key need checking. The hand-made `token` key doesn't satisfy that.

A second status also leads to a Secret, but a different one. When a new pod stays at `Init:0/1`, the question is whether the server certificate's Secret, or one of its keys, is missing. If so, the fix is to run setup again or to create `tunnel-tls` again.

Both stalls deserve an immediate fix, because the old pods serve only until they restart.